`outputSchema` is an optional declaration on a Model Context Protocol (MCP) tool that describes the tool's structured result, `structuredContent`. In the `2026-07-28` protocol revision its root may be any JSON Schema and is not limited to an object. The `get_alerts` tool, for instance, declares a schema whose root is an array. A server cannot offer an array-rooted schema under the legacy `2025-11-25` `initialize` handshake.